# How to Keep Web Search Off in an Existing Claude Enterprise Organization

Anthropic's Claude changelog entry of December 16, 2026 said that web search would be turned on by default on January 15, 2027 for existing Enterprise organizations that haven't saved a setting for it. An organization that prefers to leave the feature off has a way to do so, and the deadline is tied to that date.

## Before starting

Know what is being decided. With web search, Claude can search the web and read linked pages, and the search results count toward usage.

Check whether the change reaches the organization at all. Anthropic said that organizations with HIPAA or CMEK, along with those on K-12 programs, aren't affected. For other existing Enterprise organizations, the question is whether a setting for web search has been saved, because the January 15 change was announced for those without one.

## Steps

1. Open **Organization settings**.
2. Go to **Capabilities**. In these settings, the **Web search** switch appears under **Data sources**.
3. Select **Keep disabled**.
4. Do this before January 15, 2027.

## If no action is taken

Consider an existing Enterprise organization that has never saved a web search setting and belongs to none of the excluded groups. If it does not select **Keep disabled** before January 15, 2027, then under Anthropic's announcement web search turns on for it that day. From then on, Claude can search the web and read linked pages there, and the results of those searches count toward usage.